**The per-conversation count: two questions**

The per-conversation count asks two things about each Claude API conversation: did it break, and at which turn? It is the figure that shows whether a fix for preserved thinking succeeded. Preserved thinking is the check, on models such as Claude Mythos 5.2 and Opus 5.5, that replayed `thinking` blocks still match the conversation they came from. Its unit of measurement is conversations that keep their reasoning, not requests that pass.